**My new credential collides with an existing one of the same type in our Claude Tag Bundle, and mine should win. What's the cleanest way to swap it in?**

Update the existing credential. When the Claude Tag API (beta, Claude Enterprise organizations only) returns `credential_already_exists` (`409`), the colliding credential's ID is in `error.details.credential_id`. Read it first, because it might hold someone else's secret, which you can't restore. If its type matches yours, send an update to that credential with your secret and your settings, and send `null` for each optional field that you don't use.

Did the `409` come from updating a different credential? You can delete that other one afterward. This update route applies only to matching types. A credential of another type is replaced by deleting it and resending your request.